# Side by side: the two Python calls that open a previewed stream

The Python SDK for Claude Managed Agents (beta, header `managed-agents-2026-04-01`) has two methods for reading events with live text previews. Both take `event_deltas=["agent.message"]`, which asks for `event_start` and `event_delta` events on that connection ahead of the complete `agent.message`.

**Session level**

```python
with client.beta.sessions.events.stream(
    session.id, event_deltas=["agent.message"]
) as stream:
    client.beta.sessions.events.send(
        session.id,
        events=[
            {
                "type": "user.message",
                "content": [{"type": "text", "text": "Summarize the changelog."}],
            },
        ],
    )
    for event in stream:
        if event.type == "session.status_idle":
            break
```

**Thread level**, where `child_thread` is a subagent's thread in a multiagent session:

```python
with client.beta.sessions.threads.events.stream(
    child_thread.id,
    session_id=session.id,
    event_deltas=["agent.message"],
) as stream:
    for event in stream:
        if event.type == "event_delta":
            print(event.delta.content.text, end="")
        elif event.type == "agent.message":
            print()
            for block in event.content:
                if block.type == "text":
                    print(block.text, end="")
        elif event.type == "session.thread_status_idle":
            break
```

| | Session level | Thread level |
| --- | --- | --- |
| Positional argument | `session.id` | `child_thread.id` |
| Extra keyword | None | `session_id=session.id` |
| Loop exit | `session.status_idle` | `session.thread_status_idle` |

In the first snippet the order is deliberate: the stream opens, the `user.message` goes out inside the `with` block, and iteration follows. That skeleton omits preview handling. A full version also reacts to `span.model_request_end`, which signals that no more deltas are coming, by closing previews whose buffered message never showed up.

The second snippet prints fragments as they come, then treats the text blocks of the buffered message as the record. Its exit event fires when the thread's turn is complete and the thread is idle.